The Claude Tag settings `enabled` (whether Claude is on), `guest_policy` (the guest policy), and `reply_mode` (the reply mode) get different treatment under Claude Tag read-only mode. Manual changes to `enabled` and `guest_policy` in claude.ai or Slack are refused for everyone on channels, group direct messages, workspaces, and the Slack defaults, which are Claude Tag's **Slack** page in claude.ai. A manual change to `reply_mode` is allowed. The mode accompanies the Claude Tag API, in beta for Claude Enterprise organizations only.